The `customer-inquiry-intake` skill in Claude for Manufacturing instructs Claude never to present a no-bid (a recommendation against quoting a job) as a decision. Its stated reason is the limit of what it can see. The skill has no knowledge of the plant's relationship with the customer, of a strategic reason to accept a marginal job, or of a conversation somebody had at a trade show last month. In the words of its bid/no-bid reference, "It knows what is in the data, and the data is not all of it."